`runner.append_messages(message, tool_results)` is the take-over call of the tool runner (beta) in Anthropic's Python SDK, but it does not stop the tool function. The function that Claude asked for still runs, so an approval gate belongs inside the function, which can return a "user declined" result. Leaving the loop with `break` does stop the function, though the call stays pending. Close the runner first, from within the loop body:

```python
runner.close()
break
```